A developer building a live-captioning tool does her text processing on a worker thread and needs to hand results back to the video library, which accepts calls only from the main thread.

The Zoom plugin's troubleshooting guide for the Zoom Video SDK on Linux uses `g_idle_add()` for this. The function is thread-safe and queues work onto the GLib main loop:

```cpp
struct CallContext {
    IZoomVideoSDK* sdk;
    std::string data;
};

static gboolean executeOnMainThread(gpointer data) {
    auto* ctx = static_cast<CallContext*>(data);
    // Make SDK calls here — this runs on the GLib main thread
    delete ctx;
    return G_SOURCE_REMOVE;
}

// From a background thread:
auto* ctx = new CallContext{sdk_, someData};
g_idle_add(executeOnMainThread, ctx);
```

The worker allocates a context struct holding the SDK pointer and its data, then passes it to `g_idle_add`. The callback makes the SDK calls, deletes the context and returns `G_SOURCE_REMOVE`. Calling the SDK directly from the worker would return error code 2.